**Q: I saw a "2-minute redline" figure attached to Box. What was tested, and did it do more than swap one word?**

A member of Box's internal team tested the Box Agent, Box's AI agent, on a real contract. The request was to show redlines, meaning marked-up edits, for changing the governing jurisdiction from New York to California. According to Anthropic's Box case study, the agent output the entire document in 2 minutes instead of an afternoon of manual review. The edits went beyond the state name. Darryl Sladden, Staff Product Manager for AI at Box, said, "It was smart enough to change not only the state, but the city and all the additional clauses that talked about court."